**`schema_enforcement_failed`, early stops and `error` events in strict streams**

`stop_reason: "schema_enforcement_failed"` is one of three possible endings for a Claude API stream in which a strict tool call (`strict: true`) was left unfinished. The second is an early stop, with `max_tokens` as an example. The third is an `error` event. None of these is the `tool_use` stop reason, so the tool calls in such a response should not be run.